**SEP-1613 requirements for MCP clients**

SEP-1613, a Model Context Protocol (MCP) proposal created on 2025-10-06, sets two requirements for clients. A client MUST validate schemas according to their dialect, which is the JSON Schema version declared in `$schema` or, when none is declared, the default of 2020-12. A client MUST also support at least JSON Schema 2020-12. Since SEP-1613 is kept as a historical record, the current MCP specification is authoritative for what clients need now.